`memory_precondition_failed_error` is the `409` error that Claude Managed Agents (beta) returns when the hash in an UpdateMemory request's `precondition` doesn't match the memory. A memory is a text document in a persistent memory store. The `precondition` is optional, its type is `content_sha256`, and `update` is the only memory operation that accepts it.

```json
{
  "content": "...",
  "precondition": {"type": "content_sha256", "content_sha256": "..."}
}
```

A different `409`, `memory_path_conflict_error`, comes from creating a memory at an occupied path.